One identity, selected by the user when connecting, sets the boundary for what an AI assistant can touch through this connector. Each action is limited to the data belonging to that chosen identity. This scoping rule is stated in the Claude marketplace listing for Inkbox, a plugin that gives assistants their own email address and phone number.